Store staff photograph grocery shelves, and an auditing service on Claude Sonnet 4.6 draws boxes around empty slots by converting the model's positions back to the original photo size. The team expects Claude Sonnet 5.6 to be cheaper across the board.

The price per token is lower, but the same text produces about 30 percent more tokens than on Claude Sonnet 4.6. Code migrating from Claude Sonnet 4.6, 4.5, 4 or Claude Haiku 4.5 has these steps:

* Budget for more text and image tokens.
* Update any code that rescales image coordinates, such as the box-drawing function.
* Plan capacity without Priority Tier if the organization has a commitment.
* Replace regional endpoints if the model is called through Claude Models on Google Cloud (Google managed).

The last two are conditional, so a service with no commitment and no such Google Cloud calls skips them.